**Q: I keep seeing a file called gotchas.md mentioned with the build-connector skill. What is it, and where does it live?**

It is a reference file for build-connector, a skill in Anthropic's Small Business plugin, which is kept in the GitHub repository anthropics/knowledge-work-plugins. The file's path there is `small-business/skills/build-connector/reference/gotchas.md`. It lists the failure modes Claude should avoid when connecting a business owner's tools, and most entries give a reason along with a bad and a good example. Topics include asking for passwords, requesting too much access and overselling reliability. The file opens with a warning: "Several of these are security issues, and the owner will not be thinking about any of them."